A downward effort sweep is an acceptable way to trim cost on a Claude app under two conditions: the app already uses a current-generation model, and its prompt is tuned. The sweep begins at the present setting and lowers effort from there. One addition is mandatory, a single probe of the next tier up at low effort. A sweep lacking it can find quality fine and cost high at the lower tier, never escalate, and leave a possibly cheaper and better configuration untested.